**Where do the recommendations in "The AI-native SDLC playbook" come from?**

By its own account, they come from Anthropic's Applied AI team. The playbook, written by Louis Claxton and published on claude.com on August 21, 2026, is a stage-by-stage guide to changing the software development lifecycle (SDLC) with AI. Its closing thoughts say that the guide "consolidated many of the real best practices our Applied AI team executes on a daily basis for our customers." The wording is "many of" those practices, so the playbook does not claim to cover everything the team does. The description of them as real, daily practice is the playbook's own claim.